`/claude-api migrate` is the claude-api skill workflow for moving a Claude app to a newer model. It is the follow-up to `/claude-api build-eval` in one specific case: the eval was built because of a planned model move, and that move hasn't happened yet. The eval-building workflow points the user to `migrate` at handover, after summarizing the artifacts and the baseline score.